**`ConnectTimeout` for Claude Desktop SSH sessions**

`ConnectTimeout`, set in a host's `~/.ssh/config` entry, gives a Claude Desktop SSH connection enough time on a slow route. By default, a connection times out after 30 seconds. With the device's OpenSSH client, a route through a jump host or a `ProxyCommand` can get more time than that. Set `ConnectTimeout` when a route is always slow, or when it times out while the user types or approves a sign-in.